SEP-1686, the Model Context Protocol (MCP) Tasks proposal created on 2025-10-20, aimed to let MCP servers expose existing workflow systems through thin wrappers. Its examples were AWS Step Functions, Workflows for Google Cloud and CI/CD platforms, all of which already maintain execution state, logs and results. A server could surface those systems' existing APIs and keep their reliability, without handing the responsibility for polling to a fallible agent.